An existing Anthropic commitment can cover Claude usage in a third-party router, and paying as you go is the alternative, when a customer links a Claude Platform organization that Anthropic bills directly. This is the linked billing arrangement, in beta, that Ramp Router supports. According to the Claude Marketplace listing, it does not accept some credits, and a subscription charged by Ramp Router, if there is one, comes as a separate bill.